Crop reports arrive daily at an agricultural analytics firm whose Go pipeline runs on Google Cloud. The firm has chosen Claude Models on Google Cloud (Google managed) to summarize them, and a new hire needs to know which package to import and how to authenticate.

In the Anthropic Go SDK, the Google-managed offering is served by the `vertex` package:

```go
import "github.com/anthropics/anthropic-sdk-go/v2/vertex"
```

The package has two functions for this. `vertex.WithGoogleAuth(ctx, region, projectID)` takes a context, a region and a project ID. `vertex.WithCredentials(ctx, region, projectID, creds)` takes the same three arguments plus a credentials value, which fits a pipeline that already holds one.

The word "managed" in the offering's name decides the import. Claude Models on Google Cloud (Anthropic managed) is reached through a different package, `googlecloud`, whose client is in beta.